**Q: I run a small online shop and a couple of us share the shipping work in Sendcloud. If I connect my account to Claude, I'm assuming Claude's access follows my own Sendcloud permissions. Is that right? And what does it cover?**

That is right. The Claude marketplace listing for the plugin from Sendcloud, a shipping platform, states: "Access follows your existing Sendcloud permissions." The permissions you already hold in Sendcloud therefore set what can be reached through Claude.

On coverage, the listing says that once you connect your Sendcloud account to Claude, you can manage the whole delivery journey just by asking. It names six parts of that journey: orders, labels, tracking, returns, service points and checkout.